**Questions admins ask about seeing and removing Claude Tag records**

*Will our organization's data export contain what Claude did in Slack?*
No. Claude Tag, which runs Claude in a Slack workspace, keeps session transcripts and memory (the notes Claude saves) outside those exports.

*How can we read transcripts, then?*
Organizations on the Enterprise plan that have the Compliance API enabled can list Claude Tag sessions and read the transcripts through that API.

*Do direct messages count as sessions?*
Yes. A direct-message conversation gets the same treatment as a channel thread: it is a session with a transcript, stored together with Claude's notes for that conversation.

*A member only opened a direct message and never typed. Is anything stored?*
The welcome is. On first opening, Claude suggests channels based on that member's recent activity in public channels, and this short session is stored like any other.

*Can an admin delete just one thread's transcript?*
Not from Slack or from the Claude admin settings. With the Enterprise plan and the Compliance API enabled, a session can be deleted through the API. Requests that the available controls don't cover go to the account team or to privacy@anthropic.com.

*What if the problem is a wrong note and not a transcript?*
Someone in the channel can tell Claude to forget the entry. An Owner can also open the workspace's page from the **Channels** tab (or a channel's page, when the channel has its own memory), choose **View memory files** from the **⋯** menu if it is listed, pick the file, and select **Delete**. Only the Owner role can delete memory files.